Race organisers using a marathon-results tool often find a late timing file after the agent has begun its work. Today the app makes them wait until every file is in hand before anything starts.

That wait is unnecessary with Claude Managed Agents, where an uploaded file can join a session that is already open. The Claude PHP SDK handles it through session resources in the `beta` namespace:

```php
$resource = $client->beta->sessions->resources->add(
    $session->id,
    type: 'file',
    fileID: $file->id,
);

// later, if it is no longer wanted
$client->beta->sessions->resources->delete($resource->id, sessionID: $session->id);
```

Here `$file` is the result of `$client->files->upload()`. The `add()` call returns a resource with its own ID, starting with `sesrsc_`. Detaching uses that resource ID, not the file ID, as the first argument, with the session passed as `sessionID:`.